**Decision Guide: What Varies in a month-end-prep Close Packet and What Stays Fixed**

The month-end-prep skill in Anthropic's small-business plugin builds a close packet, made of an xlsx workbook and a PDF summary. Several parts of its format depend on the situation.

**If prior-month data is available,** the P&L sheet gains a month-over-month comparison column. With or without it, the sheet is a formatted copy of the ledger's P&L for the target month, with Category and Amount columns. The row order does not change: Revenue subtotal, COGS subtotal, Gross Profit in bold, Gross Margin % in bold and formatted as %, one row for each operating expense category, Total Operating Expenses, and Net Income in bold.

**If the checklist left open flags,** list them on the Action Items sheet under Category, Date, Amount (in the business's currency), Vendor / Customer and Description, the last saying what is wrong and what to do. Choose among four categories: Needs Attention (uncategorized or unreconciled), Missing Receipt, Duplicate and Reconciliation Flag. **If none remain,** show one row reading "No open action items — books are clean."

**If Gusto supplied the contractor row** on the Payroll sheet, which exists only with a payroll connector connected, add the footnote "Contractor payments cover US contractors only." In every case that sheet shows totals without employee names or per-person amounts, since the format holds that an accountant needs the run count and month totals.

**If a script is running,** generate the PDF with the `xlsxwriter` or `reportlab` Python library. The other route is for Claude to render the content and export it with the Desktop connector's print-to-PDF capability. **If no script is available,** the user can print the PDF from the xlsx P&L sheet.